For a rating on each clause of an MSA, a brief reason for each rating, and redlines with a rationale for opposing counsel wherever a clause is yellow or red, copy this into Claude Cowork once the folder with the contract and playbook is added:

```
Review this MSA clause by clause against our contract playbook. For each clause, mark it green, yellow, or red against our standard, explain why in one or two sentences, and where it's yellow or red draft the redline and the rationale for opposing counsel.
```

This is Claude Academy's recommended prompt for contract redlining.